**Thousands of product reviews in a loop**

Every night, Priya's script at an online furniture shop loops over the day's product reviews and sends them to Claude one request after another. She would like to submit the work as a group and clear out old jobs afterward.

The message batches API, which handles messages as a batch, is the feature to look at. The Anthropic TypeScript SDK added it in version 0.29.0 (2024-10-08). Removing a batch came later: version 0.34.0 (2024-12-20) added the message batch delete endpoint.

The gap between the two releases matters for her cleanup step. An installation between 0.29.0 and 0.33.0 includes message batches but predates the delete endpoint. To have both in one script, Priya should run version 0.34.0 or newer of the TypeScript SDK.